**When directory owners keep their own Claude Code conventions**

Suppose the owners of `packages/api/` in a monorepo want to maintain their area's conventions themselves and have those instructions versioned with their code. In Claude Code, the fit for this is a file placed in the directory itself, next to the source files: a per-directory `CLAUDE.md`. Starting Claude from `packages/api/` puts that file in context at launch, while a session begun at the repository root picks it up on demand.